A vice president overseeing support teams in several countries fears that automating at her company's size will drag satisfaction scores down. She needs evidence from a large organization before she commits.

Anthropic's case study on Intercom cites Lightspeed, a large enterprise, to show that Fin, Intercom's Claude-powered AI support agent, can scale while maintaining quality. Using AI across its global support operations, Lightspeed achieved resolution rates of up to 65% while customer satisfaction scores stayed stable. Its AI system was involved in 99% of conversations. That enabled Lightspeed's support agents to close 31% more conversations daily while reducing training time and costs to serve.

The 99% and the 65% measure different things: the first counts conversations the AI system was involved in, and the second is the upper end of the resolution rate.